**Before our test suite runs its no-reasoning cases against Claude Haiku 5.5, I'd like it to confirm what the model permits. What does that look like in the Anthropic Python SDK?**

Retrieve the model from the Models API, confirm that `capabilities` is present, and read the `supported` flag on each of the two values that turn off thinking:

```python
import anthropic

model = anthropic.Anthropic().models.retrieve("claude-haiku-5-5")

if model.capabilities:
    types = model.capabilities.thinking.types
    print("disabled:", types.disabled.supported)
    print("between_tools:", types.between_tools.supported)
```

Keep the `if model.capabilities:` guard ahead of the nested lookups. Each flag says whether the model accepts that string as `thinking.type` on the Messages API. Sending a value whose `supported` is `false` produces a 400 error, so your tests should use only a value that passes this check.